# Sending only the new messages from Go

A Go application that wants to stop transmitting the full conversation history on every request can have the server keep that history instead. Each call then includes just the messages added since the last turn. In the Anthropic Go SDK (anthropic-sdk-go), the feature that does this is the message thread, which is in beta and is reached through `client.Beta.Messages.NewThread(...)`.